**The `spawn-runner` hook's image controls on-demand upgrades**

The `spawn-runner` hook boots on-demand Claude Code self-hosted runners, so upgrading them means changing the image it starts, after reading the changelog entries between your version and the new one. Each new runner then gets the new version. Runners already up, including standby runners that `--min-idle` started, keep their version until they exit. Don't restart them: a runner's work order is single-use. Self-hosted environments are in public beta on Team and Enterprise plans.